A shared client library that lets callers pick any Claude model inherits a source of inconsistency. Default thinking preservation varies by model class, so the same conversation retains all earlier thinking on Claude Opus 4.6 but only the in-progress turn's thinking on Claude Haiku 4.5. Relying on the default is therefore discouraged for such code. The fix on the Claude API is to add the beta context editing strategy `clear_thinking_20251015` and state `keep` explicitly.